The invoice-parsing script that Mei bundled for her accounting team works on her laptop. On a colleague's machine it stops without printing anything, and an empty invoice file makes it crash. The script lives in `scripts/`, the optional directory of an Agent Skill that holds code agents can run, and the Agent Skills format gives three guidelines for such code. A script should be self-contained or clearly document its dependencies, so Mei either removes the outside library or states plainly that it is needed. It should include helpful error messages, so the silent exit becomes a line saying what went wrong. It should also handle edge cases gracefully, which for her means dealing with the empty file instead of crashing on it.